A solutions consultant who works with Vanta customers is asked by a client whether they will be able to put a question about a failed security check to an AI system and get an answer right away.

Vanta had built a version of this internally at the time of its Claude case study. It deployed an internal prototype based on the Model Context Protocol (MCP) that instantly answers questions about failing controls and remediation steps. Controls are the security safeguards that Vanta's trust management platform verifies by running tests, and remediation steps are the instructions for fixing a failure. After deploying the prototype successfully, Vanta was developing a public MCP server to extend those capabilities. The consultant can tell the client that the case study describes the prototype as deployed internally and the public server as in development.